A freelance engineer named Tomás has been asked to prototype a hosted, tool-using agent for a client. He learns best from complete worked examples and wonders where Anthropic keeps them.

He should open the `managed_agents` folder of the `anthropics/claude-cookbooks` repository on GitHub. That folder holds the Claude Managed Agents cookbooks, tutorials that show Managed Agents end to end. Managed Agents is Anthropic's hosted runtime for stateful, tool-using agents. The folder includes applied cookbooks, which build things such as a data analyst agent (`data_analyst_agent.ipynb`), a Slack bot (`slack_data_bot.ipynb`) and an incident responder (`sre_incident_responder.ipynb`). It also includes guided tutorials, which teach the Managed Agents API surface through realistic workflows. A consolidated MongoDB notebook, `CMA_with_mongodb_atlas.ipynb`, sits in the same folder. Tomás can pick an applied cookbook close to his client's problem or start with a guided tutorial.